**The `target_type` query parameter**

`target_type` is an optional query parameter of List Plugin Installation Settings (`GET /v1/organizations/plugins/{plugin_id}/installation_settings`), an endpoint of the Claude API's Plugins API for Claude Enterprise organizations. It narrows the results to settings held by one kind of target. The value `organization` selects the organization-wide setting, and the value `rbac_group` selects settings that belong to RBAC Groups.